`Anthropic.Models.Messages.Batches` is one of three SDK namespaces brought in by a C# program that creates, polls and reads a batch with the Claude Message Batches API. Its companions from the Anthropic C# SDK are `Anthropic` and `Anthropic.Models.Messages`. Three .NET namespaces complete the list of six directives: `System`, `System.Linq` and `System.Threading.Tasks`.

```csharp
using System;
using System.Linq;
using System.Threading.Tasks;
using Anthropic;
using Anthropic.Models.Messages;
using Anthropic.Models.Messages.Batches;
```